**Design note: a PHP service that reaches the Claude API through a gateway**

*Situation.* The service sends requests through a gateway that wants its own token, while the Claude API behind it wants an API key. Until now, one constructor call in the Anthropic PHP SDK supplied both:

```php
$client = new Client(apiKey: $key, authToken: $token);
```

Earlier SDK versions put the key in `X-Api-Key` and the token in `Authorization`.

*What breaks.* In the SDK release for API version `2026-10-21`, that line throws `\InvalidArgumentException` with this message: "Pass at most one of `apiKey`, `authToken`, or `credentials`. Received `apiKey`, `authToken`."

*Rejected option.* The team considered moving the key into `ANTHROPIC_API_KEY` and passing only the token. Older releases would have sent the environment's key next to the token. The new release does not: once a credential is passed, the client reads none from the environment or from a profile on disk. The request would carry the token and nothing else.

*Decision.* The design has three parts.

1. The client is built with the gateway token as its single credential:

   ```php
   $client = new Client(authToken: $token);
   ```

2. A middleware adds the API key to each request as the `X-Api-Key` header.
3. The gateway removes its `Authorization` header before it forwards the request.

The third part matters because the Claude API expects one credential for each request. Two headers travel from the service to the gateway, and only the key continues to the API.